**Finding out whether a person or a key created a Plugin**

A Plugin in a Claude Enterprise organization can be traced to either an organization member or an Admin API key. For a member, the Plugins API returns type `user_actor` with a `user_id` and an `email_address`; that address can be null, for instance after the person has left the organization. For a key, it returns type `api_actor` with `api_key_id`, matching how the Compliance API activity feed shows the key. With no recorded creator, the value is null. All of this sits in `created_by`. The API is closed to Claude Console and HIPAA-readiness organizations.